`/claude-api latency-optimize` treats unbilled work and billed work differently when a question to the user is still open. Reading the code that calls the Claude API, fetching documentation and profiling where the time goes all proceed: the workflow states the default it is assuming and starts. Spending has a default too, but it is always "nothing billed", so an unanswered question about money means that no paid run takes place.